The Claude Cookbook zoom tool, which crops a region of an image and returns it to Claude magnified, is demonstrated on charts but is not limited to them. The pattern applies anywhere detail is small relative to the image. Suitable inputs include dense documents, diagrams, UI screenshots, schematics, scanned forms and photos of labels. In each case Claude requests a region and the tool supplies an enlarged crop taken from the full-resolution original.